**Do init-error alerts cover SessionStart hooks?**

*We already alert on session init errors for our self-hosted Claude Code runners, so I assumed there's nothing separate for SessionStart hooks. Right?*

There is a separate metric and a separate sample rule, `ClaudeRunnerSessionStartHookErrors`. Runners, which execute cloud sessions on your hosts in Claude Code self-hosted environments (public beta on Team and Enterprise plans), count these failures in `claude_code_self_hosted_runner_session_start_hook_errors_total`:

```yaml
- alert: ClaudeRunnerSessionStartHookErrors
  expr: sum by (namespace) (increase(claude_code_self_hosted_runner_session_start_hook_errors_total[10m])) > 3
  for: 5m
  labels: {severity: warning}
  annotations:
    summary: "SessionStart hooks are failing"
```

A warning appears when one namespace sees more than 3 SessionStart hook errors within 10 minutes and the condition lasts 5 minutes. Adjust that threshold to match your fleet.